**Q: My host restarted the mcp-server-fhir process and I stayed connected, but the next day I had to log in again. Why the difference?**

Two tokens are stored in two ways. mcp-server-fhir, in Anthropic's `healthcare` plugin, caches the connection (the base URL plus the access token, with a TTL of at most 1 hour) to `os.tmpdir()`. The file has mode 0600 and is ownership-checked. That cache is what lets the connection survive the host respawning the stdio subprocess.

The refresh token is held in memory only and is never persisted, since no OS keyring is used. As a result, a fresh SMART login is needed once per session or host where the access token has expired.